A platform engineer at a logistics firm keeps a hand-written log of what happens in his team's Claude organization, asking colleagues to jot entries into a shared spreadsheet. Entries go missing, and he would rather have the platform record activity itself.

Turning on the Compliance API does that. In the Claude API, a request to the beta endpoint `POST /v1/organizations/compliance_settings` with `state` set to `enabled` has two effects: the Compliance API is switched on, and the capture of organization activity events begins. The request body is short:

```json
{
  "state": {
    "type": "enabled"
  }
}
```

The engineer sends it once and checks the response, whose `state` field reflects whether the Compliance API is enabled. No second call is needed to begin capture, since one setting controls both the API and the recording of events.